**Design note: the three places work touches in Chat and Cowork unified**

The new unified Claude experience, shown in Enterprise admin settings as Chat and Cowork unified, involves three places, and each follows its own rules.

**The conversation** is the unit of record. Whether Claude only chatted or also ran code, the features that depend on a record work from the conversation: chat history, sharing, export, the Compliance API, and the data retention setting that the organization has chosen.

**The cloud sandbox** is temporary. Longer tasks run in an isolated environment, and every conversation needing one is given a separate virtual machine that Anthropic manages. A machine left idle for a few minutes is stopped, with its disk preserved as an encrypted snapshot. Thirty days after creation, the sandbox environment expires.

**The member's computer** is an optional third place. A member can link a computer through the Claude desktop app, which lets Claude work with local folders, local MCP servers, and applications. Admins control that link through the organization's Computer access and device policies.

**Scope and timing.** The experience is available on Enterprise plans. In existing organizations it is off by default, and it turns on by default on November 16, 2026, provided that no admin has already turned it on or off and that Chat and Cloud code execution and file creation are both on. Three configurations are excluded for now: zero data retention (ZDR), the HIPAA-ready configuration, and customer-managed encryption keys (CMEK).